# Security Briefing: Tokens, Permissions and Limits in the Sentry Triage Quickstart

**Subject.** The Sentry triage quickstart in anthropics/claude-quickstarts runs a Claude Managed Agent on a schedule against Sentry's hosted MCP server. Four controls define what it can reach and do.

**How the token is obtained.** The script `oauth_setup.py` gets the Sentry OAuth grant using PKCE and writes both the access token and the refresh token straight into an Anthropic vault. No Sentry token is put in `.env`, passed as a command-line argument or included in the agent prompt. The script uses two CLI commands, one to create the credential and one to probe it:

```bash
ant beta:vaults:credentials create
ant beta:vaults:credentials mcp-oauth-validate
```

**How the token is used.** The vault entry is an `mcp_oauth` credential keyed to `https://mcp.sentry.dev/mcp`. Anthropic attaches it to the agent's connection to that server and refreshes it using the stored refresh token. It stays out of the sandbox, and the model never sees it.

**What the access allows.** Two independent limits keep access read-only. The user applies the first on Sentry's approval screen by unticking **Triage Issues** and **Manage Projects & Teams**, which leaves only **Inspect Issues & Events** and **Seer** checked. The agent applies the second through an allowlist of four MCP tools: `search_issues`, `search_events`, `get_sentry_resource` and `analyze_issue_with_seer`.

**What the agent does with what it reads.** All Sentry content and all Seer output count as untrusted data. Resolving issues, modifying code, running Autofix and opening pull requests are actions the agent does not take.